"Be explicit and clear" is the first core technique in Anthropic's article "Best practices for prompt engineering for 2026." Its key principle is to tell the model exactly what you want to see and not to assume it will infer it. The article's vague example is "Create an analytics dashboard". The explicit version keeps that sentence and adds "Include as many relevant features and interactions as possible. Go beyond the basics to create a fully-featured implementation." The addition requests comprehensive features and signals that the model should exceed the minimum.